Priya, a solutions engineer, has to estimate an integration for a client's support centre on Zoom and wants to know how many calls there are to cover for staff, teams and text messages. The Zoom plugin for Claude, kept under `partner-built/zoom-plugin` in Anthropic's knowledge-work-plugins GitHub repository, contains an endpoint inventory for the Zoom Contact Center API. Its methods and paths are generated from the official Zoom API Hub OpenAPI document, and every path hangs off the base URL `https://api.zoom.us/v2`.

The inventory groups operations by tag. For Priya's estimate, the Skills tag holds 11 operations, SMS holds 1, Teams 14, Users 22 and Variables 13. The file is `skills/rest-api/references/contact-center.md` inside the plugin. It is meant for discovering endpoints, and it directs readers to each API Hub operation page for the exact scopes before they implement a call.